A Claude in Chrome pilot tests the browser extension with a subset of users in a Team or Enterprise organization before a broader rollout. It has five steps:

1. Enable the extension at the organization level.
2. Configure a restrictive allowlist, the list of sites Claude is permitted to access, limited to specific, trusted sites.
3. Limit which employees can install the extension by using IT controls.
4. Share the article "Use Claude in Chrome safely" with pilot users.
5. Gather feedback and expand access over time.